**Abacum plugin for Claude: what would I actually use it for?**

The plugin's Claude marketplace listing names three uses. You can track performance against budget, see the variance behind what moved, and compare scenarios. According to the listing, all three run on the same numbers that your team plans on, because the answers come straight from your Abacum data. The tool list includes names that match these jobs, such as `abacum_get_variance_analysis` and `abacum_get_scenarios`. A typical question would be why a result came in away from budget, or how two scenarios differ. Claude can only reach what your Abacum user can see.